**Two shortcuts in a deployment pipeline**

The pipeline for a home-renovation estimator has two rules about the cloud buckets behind its Claude workspaces: open traffic once a bucket is marked in use, and revoke access once no workspace points at it.

Both rules misread the statuses of customer-owned storage in Enterprise Frontier Safeguards (EFS, in beta). An External Storage, Anthropic's record of your bucket in the Admin API, is `active` when at least one workspace is set to use it. **Active** can show in the Claude Console before any objects arrive, so it doesn't prove that anything is stored. Check for new objects under `slab/` instead.

`draining` means that no workspace uses the bucket now but at least one did before. Keep the bucket, and keep Anthropic's access to it, so the revoke rule must skip buckets in this status.